**Design note: one conversation store for on-demand compaction across platforms**

*Context.* Our chat service calls Claude through several providers. We are adopting on-demand compaction, a beta feature in which a request with the `compaction` parameter returns a signed summary block that replaces earlier messages.

*Platforms.* It is in beta on Microsoft Foundry, Claude Platform on AWS, Amazon Bedrock, the Claude API, and Claude Models on Google Cloud (Google managed as well as Anthropic managed). One adapter needs its own handling: with Amazon Bedrock's `bedrock-runtime`, the feature is reached via the InvokeModel API, and the beta, `compact-2026-09-04`, travels in the request body.

*Model allowlist.* The service offers compaction only for supported models: `claude-haiku-5-5`; `claude-sonnet-4-6`, `claude-sonnet-5`, `claude-sonnet-5-5`, `claude-sonnet-5-6`; `claude-opus-4-6`, `claude-opus-4-7`, `claude-opus-4-8`, `claude-opus-5`, `claude-opus-5-5`, `claude-opus-5-6`; `claude-mythos-preview`, `claude-mythos-5`, `claude-mythos-5-1`, `claude-mythos-5-2`; and `claude-fable-5`, `claude-fable-5-1`, `claude-fable-5-2`.

*Stored block.* A compaction response holds one block with `"type": "compaction"`, a `content` field of readable summary text, and a `signature`. We save the whole block verbatim and never edit it, because it has to go back to the API exactly as it arrived. Saving only the summary string would lose the signature.

*Request assembly.* Once a block exists, the builder writes it as the first item in `messages`, leaves out the messages it summarized, and appends the next turn after it. Claude receives the summary in the place of those messages. Each request that includes the block also sends the `compact-2026-09-04` beta, just as the summary request did.